**Q: New to Claude Science. Where do I control how much Claude does on its own?**

Look in the message box. Claude Science has a permission setting there that determines how independently Claude works, and it offers two options, **Auto** and **Manual**. Choose Auto and Claude carries on without pausing to ask about every step, with automated safety checks running ahead of most of its actions. Choose Manual and Claude asks you first when it wants to use a new tool or open a new site. Whichever you pick covers the entire conversation, and you're free to switch whenever you like.